**Comparing the process tools and the artifact tools of the Within plugin**

The Within plugin, listed in the Claude marketplace with the tagline "Explore your org's processes," brings an organization's operational knowledge and its processes into an AI assistant such as Claude. Two groups of its tools can be set side by side: nine process tools and four artifact tools. The comparison below sorts them by the verb that starts each name.

| Name begins with | Process tools | Artifact tools |
|---|---|---|
| search | `search_processes` | `search_artifacts`, `search_artifact_text` |
| get | `get_process_details`, `get_process_hierarchy`, `get_hierarchy_node_details`, `get_process_observations`, `get_observation_citation`, `get_recent_process_changes` | `get_artifact_content`, `get_artifact_details` |
| query | `query_process_details`, `query_process_hierarchy` | none |

Several differences stand out in the names. The process group has a single search tool, while the artifact group has two, one of them ending in `_text`. Only the process group contains `query_` tools, and each of those two has a `get_` counterpart on the same subject: `query_process_details` pairs with `get_process_details`, and `query_process_hierarchy` pairs with `get_process_hierarchy`.

The groups also share a pattern. Each has a tool ending in `_details`: `get_artifact_details` on the artifact side, and `get_process_details`, `query_process_details` and `get_hierarchy_node_details` on the process side. The process names mention hierarchy, observations, citations and recent changes, whereas the artifact names mention text, content and details.